Two people planning their wedding have been handed lists of color names before and found them hard to picture. They want to see the shades on something real and to know which color does which job.

Pagespool's Color Palette Generator plugin for Claude addresses both wishes. Along with a palette of up to eight matching colors, Claude says what each color is for. It also shows the colors together with their hex codes, the short codes that identify an exact color, applied to one of five settings: a house, a room, a website, a brand sheet or a wedding invitation. For this couple the invitation is the obvious choice. A homeowner could view a palette on a house or in a room, and a shop owner on a website or brand sheet.